**`k12-check-for-understanding`: no process talk**

The `k12-check-for-understanding` skill in Anthropic's anthropics/k12-teacher-skills repository requires its student and teacher files to read as though the check simply exists. Phrases such as `Confirmed with teacher`, `by teacher request` and `as you asked` are excluded, along with any badge holding them. So is any trace of the checks Claude ran before delivering. The focus of the check is written as a fact about the mathematics, as in "Two components: identifying coin values, and adding a mixed set of coins".